**Retiring a workspace: does killing the key clear it out?**

*Q: We're shutting down an old project on Claude Platform. My plan is to disable its customer-managed key and call the data gone. Any catch?*

Several. Disabling or revoking a customer-managed key (the encryption key in your own key management service) blocks decryption: within about an hour of disabling it, Anthropic can't decrypt what the key protects. The data itself isn't deleted, and any reads that took place earlier aren't reversed. A small set of records also sits outside the key's coverage. Treat deleting the key as a separate decision, because a deleted key can't be brought back, whereas a disabled key can be re-enabled. Anthropic's customer-managed encryption keys guide explains what revoking means, and it's worth reading before you act.